# Code review: a script that pushes Claude Code settings to an RBAC Group

The pull request adds this bash step, described as "add a `.env` deny rule to the group's existing settings." It calls the Claude Code Managed Settings API, which is in beta and limited to Claude Enterprise organizations.

```bash
curl https://api.anthropic.com/v1/organizations/claude_code/managed_settings/rbac_groups/$RBAC_GROUP_ID \
    -H 'Content-Type: application/json' \
    -H 'anthropic-version: 2026-10-21' \
    -H 'anthropic-beta: ce-claude-code-managed-settings-2026-10-06' \
    -H "Authorization: Bearer $ANTHROPIC_API_KEY" \
    -d '{"settings": {"permissions": {"deny": ["Read(./.env)"]}}}'
```

**Blocking: the description and the behavior disagree.** The request is well formed, and it sets a rule that denies reading `.env`. It does not add that rule to what is stored, though. The `settings` parameter is the entire settings document, and it replaces whatever the group had. After this runs, the deny rule is all the group has left. Build the complete JSON object of Claude Code managed settings, with the new rule included, and send that.

**Check the size once the full document is in place.** The limit is 1 MiB. It is measured on compact JSON with non-ASCII characters written as Unicode escapes, so the size of a pretty-printed file on disk is not the number to compare.

**Confirm the credential.** `ANTHROPIC_API_KEY` has to be an organization-level Admin API key, and it needs the `write:claude_code_managed_settings` scope. Please note that in the script's header comment.

**Handle 503.** The step treats any failure as "settings unchanged." A write that comes back `503` may in fact have been applied. Retrying is safe, so add a retry for that status and stop logging it as a definite no-op.